**Making a channel rule take priority over what Claude remembers**

Anyone in a Slack channel can say something to Claude Tag and ask it to remember, which builds channel memory. When a rule needs to carry more weight than those remembered notes, it belongs in a field that ranks above memory and applies together with whatever an admin has set at the workspace or organization level. That field is **Channel instructions**, on the channel's Configure page.